Prompt caching, which lets Claude save the work done on an input and reuse it on later requests, is particularly valuable for three usage patterns. Users may frequently reference the same documents, continue conversations, or iterate on similar prompts. In each case the activity needs to happen within a short timeframe, since the cache is short-lived, and only content that repeats exactly benefits from the saved work.